Anthropic's webinar "Cooking with Claude: Building an SRE Incident Response Agent" demonstrates how a webhook kicks off an agent built with Claude Managed Agents. A single API call is all the trigger takes. Starting a session from a webhook payload, meaning the data that the webhook delivers, is one of the listed things viewers learn. SRE stands for site reliability engineering.